Text prompts, images or other inputs can all serve as the starting point when asking Claude to create a SketchUp model. One condition applies: a connector has to be set up first. That connector is the SketchUp connector for Claude, which turns a conversation into a 3D model and appears in the Claude marketplace under the name Trimble SketchUp.